Billing a linked customer can stop even though the customer did nothing, if your app changes one setting. Turning off operator-only authentication in Linked billing (a Claude Platform OAuth beta) means that only customers' own access tokens can bill, which cuts off anyone who has no such token. The end of the customer's connection also stops billing. Both triggers apply to customers billed solely as the operator service account because the one scope they approved was the deprecated `org:billing_attribution`.